Keeping a system prompt readable from cache while the Claude API repeatedly summarizes the conversation takes three settings in Python: the `compact-2026-01-12` beta, a `compact_20260112` edit that enables threshold compaction, and an ephemeral breakpoint on the system text. All three go into one `client.beta.messages.create` call, shown here for `claude-opus-5-6`:

```python
response = client.beta.messages.create(
    betas=["compact-2026-01-12"],
    model="claude-opus-5-6",
    max_tokens=16000,
    system=[{
        "type": "text",
        "text": "You are a helpful coding assistant...",
        "cache_control": {"type": "ephemeral"},
    }],
    messages=messages,
    context_management={"edits": [{"type": "compact_20260112"}]},
)
```

Here `client` is `anthropic.Anthropic()` and `messages` is the conversation list.